Which beta header goes with Anthropic's feature for creating an agent, giving it an environment, starting a session and streaming its responses? That feature, built for autonomous agents, is Claude Managed Agents, and it is in beta. The header value to associate with it ends in the digits `2026-04-01`, and spelled out in full it reads `managed-agents-2026-04-01`.